**When Anthropic launched test case generation and output comparison in the Console, weren't they limited to a select group of customers?**

No. Anthropic's July 9, 2024 announcement said that both features were available to all users on the Anthropic Console. Test case generation has Claude create sample inputs for a prompt, and output comparison shows the responses from two or more prompts side by side. For more on generating and evaluating prompts with Claude, Anthropic pointed readers to its docs.